**Create requests, continue requests and `tools`**

A create request starts a message thread in the Claude Messages API, and every request after it is a continue request. Continue requests can't send `tools`, so the create request is where the wait tool, which Claude calls to wait on async tool calls, has to be declared. If the declaration was missed, replay the conversation in a new create request that contains it. The replay changes `tools`, which on some models means leaving out the `thinking` blocks.